Grace, a build engineer, likes a changelog routine that a connected server gives Claude Code in her terminal. She wants it to run unattended every night, and she is choosing between a script that calls `claude -p`, a GitHub Actions workflow, and a small program on the Agent SDK.

None of the three will load that routine. It is an MCP skill, meaning a skill delivered by a Model Context Protocol server, and MCP skills aren't supported in `claude -p` sessions, in Claude Code GitHub Actions, or in the Agent SDK.

To keep using the skill, Grace runs it where MCP skills are supported, such as an interactive terminal session or the VS Code extension. There she can ask Claude to use it or type its `<server>:<skill>` name as a command, for example:

```text
/docs:pdf report.pdf
```